**Asking a person before a tool fires, without leaving the runner**

*Our Claude agent has a `send_email` tool, and I want someone to click OK first. We're already built on the SDK tool runner. What's the approach that works regardless of language?*

Human-in-the-loop approval is best done with the manual agentic loop, where your code decides when each tool executes. If you stay on the tool runner, the beta helper that executes tools automatically, put the gate inside the tool's run function. Ask for approval there, and when the person says no, return a "user declined" result instead of executing. For `send_email`, the function checks first and sends nothing on a refusal. Gating inside the function works in every Claude SDK that has a runner.